Gustavo, a systems administrator, is forwarded an Outlook error that tells the user to talk to him about model versions. He is puzzled, since his gateway does serve a recent Opus model.

Claude for Outlook can add this to 400, 401, and 403 errors: "If this keeps happening, tell your administrator that Claude for Outlook needs Opus 4.7 or later, or Sonnet 5 or later." Those errors and the 404 can also carry a Learn more link to Model availability.

Either sign means Outlook has a list of model IDs for the connection and accepts none. On a `gateway_api_format: anthropic` gateway, the list holds the Claude models it lists or the ID typed on the "Enter model name" screen. On Foundry direct, it holds default-named deployments. A supported model can still be rejected, because Outlook reads family and version from the ID. Errors without either sign can share this cause.